An end customer with no Claude Console or claude.ai account isn't blocked from using the enrollment link your platform sends, because they can create an Anthropic account at the login step. A customer who belongs to more than one organization is asked to pick the one to link. This takes place on a site with its own login session, apart from the Claude Console and claude.ai: the Verification Portal at `portal.anthropic.com`.